**`import httpx2 as httpx` for SDK-only modules**

`import httpx2 as httpx` replaces `import httpx` in a module that uses `httpx` solely for the `anthropic` Python SDK, and it is the only `httpx` edit such a module needs for version 1.x. The alias works because `httpx2`, the fork that 1.x uses, has the same classes. The Claude API client setup below the import is untouched:

```python
import httpx2 as httpx
from anthropic import Anthropic, DefaultHttpxClient

client = Anthropic(
    timeout=httpx.Timeout(60.0, connect=5.0),
    http_client=DefaultHttpxClient(proxy="http://proxy.example", transport=httpx.HTTPTransport(retries=1)),
)
```